**What the Managed Agents MCP server leaves out**

The `managed-agents/mcp-server-typescript` quickstart in the anthropics/claude-quickstarts repository wraps the Claude Managed Agents Sessions API as an MCP (Model Context Protocol) server. Claude Desktop, Claude Code or claude.ai can then start and chat with existing agents through nine tools. Because the caller of those tools is a model, the quickstart deliberately leaves several endpoints unwrapped and gives a reason for each.

The first group concerns agent definitions. `agents.archive` is permanent and has no undo, so one bad tool call could brick a production agent. `agents.create` and `agents.update` are missing for a different reason: authoring belongs in the `ant` CLI or the Console, not in a chat turn.

The second concern is visibility. `sessions.list` would enumerate every session in the workspace. The quickstart's advice is to add it only with the same allowlist filter that its `listAgents` function uses.

The remaining omissions cover damage, secrets and missing inputs. `sessions.delete` and `environments.*` are destructive infrastructure operations. `vaults.*` and `credentials.*` handle secrets. `sessions.resources.add` needs tokens or file IDs that a chat user won't have.

A developer who wants one of these endpoints anyway makes two changes. The first is a function in `src/managed-agents.ts`. The second is a registration in `src/tools.ts` that includes the tool's scope, the declaration from which the server runs its allowlist check.